The item named `pmitz`, written in lowercase, is included in the Pmitz plugin for Claude. It implements subscription plans, feature access and usage limits in an application with Pmitz. According to its description, it should be used when adding or changing plan entitlements, quotas, seat limits or usage tracking, and embedded Java is one of the settings that the description names.